Claude for PowerPoint is the slide add-in within Claude for M365, the collection of Claude-powered add-ins for Microsoft 365 apps. It does three things with slides: it reads them, edits them, and generates new ones. In doing so it uses the user's existing templates. A person can ask for this work by chatting with Claude about the open presentation without leaving PowerPoint.